**Q: Where does the parallel-tool-calls instruction go for Claude Fable 5.1? Agent runs for many rounds.**

For long agent loops on Claude Fable 5.1, repeat it as the loop runs. After each round of tool results, send the instruction as a turn-scoped system message. The instruction itself is the ordinary parallel-calls prompt: it tells Claude to make all independent tool calls at the same time, to call tools in sequence when one call's parameters come from an earlier call's result, and never to use placeholders or guess missing parameters. What is particular to Claude Fable 5.1 is the delivery. In your loop, once a batch of tool results is ready, follow it with that turn-scoped system message, and do the same for every later round.